The owner of a travel itinerary planner that calls the Claude API would pay somewhat more for quicker plans, though not an open-ended amount. He needs a way to say so before anyone tries paid speedups. The `/claude-api latency-optimize` workflow asks "Can cost per task go up?" and offers three limits:

- **No extra cost**, the default: total cost per task stays at or below today's, and paid options count only if savings elsewhere cover them.
- **Up to double today's cost**: total cost per task stays within twice today's.
- **No cost limit**: latency is the priority, whatever it costs per task.

"Up to double today's cost" matches his position. If little can be gained inside that limit, the workflow says so and shows what relaxing it would buy. It never raises the limit on its own, since that decision belongs to him.